An independent cinema's PHP site has Claude write a one-line teaser for tonight's film as soon as the page script starts. The tracing setup was appended at the bottom of that script, beside the analytics code, and the developer is looking for a record of the teaser request.

Order is the thing to fix. An Anthropic PHP SDK call that should be traced with OpenTelemetry must come after the tracer provider, the object that produces spans, is registered. Global registration is the last link of an `Sdk::builder()` chain:

```php
use Anthropic\Client;
use OpenTelemetry\API\Trace\Propagation\TraceContextPropagator;
use OpenTelemetry\SDK\Sdk;

Sdk::builder()
    ->setTracerProvider($tracerProvider)
    ->setPropagator(TraceContextPropagator::getInstance())
    ->buildAndRegisterGlobal();

$client = new Client();
// The teaser request goes here.
```

The developer moves this block to the top, so `buildAndRegisterGlobal()` runs before the first Claude call to be traced.